# Interview question: keeping a long system prompt cached in a search-heavy agent

**Prompt to the candidate.** A travel planning agent on Claude Opus 5.6 has a very long system prompt, uses the web search server tool, and relies on threshold compaction, the Messages API beta that summarizes older context when input tokens reach a trigger. Where do the prompt caching breakpoints belong, and why?

**A strong answer starts with frequency.** With server tools, the API checks the compaction trigger at the start of every sampling iteration. One request might therefore compact several times, depending on the threshold and on how much output is generated.

**It then explains the cache effect.** Every compaction yields a new summary that must be written to the cache. With no additional breakpoint, the cached system prompt is invalidated as well and gets re-cached alongside the summary. A breakpoint at the end of the system prompt separates the two: the prompt is still read from cache, across any number of compactions, and only the summary becomes a new entry.

**It shows the Python request** (the search tool definition is omitted):

```python
response = client.beta.messages.create(
    betas=["compact-2026-01-12"],
    model="claude-opus-5-6",
    max_tokens=16000,
    system=[{
        "type": "text",
        "text": "You are a travel planner...",
        "cache_control": {"type": "ephemeral"},
    }],
    messages=messages,
    context_management={"edits": [{"type": "compact_20260112"}]},
)
```

**It names the second location.** The summary itself is cached by marking the `compaction` block when passing it back in the `assistant` message:

```json
{
  "type": "compaction",
  "content": "[summary text]",
  "cache_control": { "type": "ephemeral" }
}
```